**We only care about tool calls. Could we turn off Check prompts and tool calls, leave Validate tool calls on, and get just the tool events?**

That combination won't deliver them. In Inference hooks for Claude Enterprise, **Check prompts and tool calls** is required by both the `prompt` event and the `tool_call` event, and it is on by default. **Validate tool calls** is an additional requirement for `tool_call`, so tool call checking needs both settings on.

When you design the logic in your AI security server, the HTTPS service that returns the allow or deny verdicts, expect to answer once per response. A single verdict covers all the tool calls in that response, and it is given before any of them runs.